When projects disappear from Claude Desktop on 3P and their chats and tasks show up as an ungrouped list, the projects may be hidden rather than gone; re-enabling projects restores them. One risk applies during that period: Free up space removes old tasks and chats from those projects, and the files Claude saved in them go too. This is the off state of the boolean key `projectsEnabled` ("Allow projects", since 4.4212.0), which governs grouping chats and tasks into projects.